"Why does bias exist in AI models?" is one of the entries in Claude Academy's "How AI works" collection, grouped under "Capabilities and limitations." It explains what bias is and why it may occur. Beyond that explanation, the entry supplies tactics that people can use to spot bias in their own AI conversations.